**Removing a Skill and all its versions in one call**

A nightly cleanup job at Amara's marketing agency removes retired Skills. It loops through every version of a Skill first, because deleting the Skill itself used to be refused while any version existed.

That loop became unnecessary in version 1.67.0 (2026-08-27) of the Anthropic Ruby SDK. The release changed the beta delete method so that it removes a Skill together with all of its versions:

```ruby
deleted = client.beta.skills.delete(skill_id)
# => Anthropic::Beta::BetaDeletedSkill
```

Amara should check two things when upgrading. The return class changed from `Anthropic::Models::Beta::SkillDeleteResponse` to `Anthropic::Beta::BetaDeletedSkill`, so references to the old class need updating. Also, any code that counted on the refusal as a safety net has lost it: calling this method on a Skill that still has versions deletes those versions too.